**Fresh server, nothing installed. What are the minimum steps to get an Access Transparency log check going?**

Three steps: install Anthropic's open-source verifier `axt-verify` with Go 1.27 or newer, export your Compliance Access Key, and call `run`, which is the command to schedule.

```bash
go install github.com/anthropics/axt-verify/cmd/axt-verify@latest

export ANTHROPIC_COMPLIANCE_ACCESS_KEY="<your Compliance Access Key>"
axt-verify --org <org UUID> \
  --state /var/lib/axt-verify/<org UUID>.state \
  run
```

Take the organization UUID from the Claude Console. The `--state` file holds the checkpoint and progress that the next run starts from. Make sure that your scheduler sets `ANTHROPIC_COMPLIANCE_ACCESS_KEY` in the job's environment, since `axt-verify` never reads the key from a flag or a file. The transparency log is in beta, so its endpoints and response shapes can change.